A roster, declared as `subagents.predefined_agents` on the `multiagent_20261001` type (not on Amazon Bedrock), is the Claude Managed Agents (beta) option for well-scoped tasks. The agent passes each task to a cheaper worker or to a specialist that has its own system prompt and tools. Every roster agent works in its own session thread, a context-isolated event stream that the client can list and stream. Having a roster does not rule out an advisor; outside Amazon Bedrock, the same agent can have both.